# Questions and answers: web search in the Messages API and in Managed Agents

**How does each product get the tool?**
A Messages API request has to list Claude's web search tool in `tools`. In Claude Managed Agents, web search is on by default in the agent toolset. A Python SDK request with a location attached looks like this:

```python
import anthropic

client = anthropic.Anthropic()

response = client.messages.create(
    model="claude-opus-5-6",
    max_tokens=4096,
    messages=[{"role": "user", "content": "What's the weather in NYC?"}],
    tools=[{
        "type": "web_search_20250305",
        "name": "web_search",
        "max_uses": 5,
        "user_location": {"type": "approximate", "city": "New York"},
    }],
)
```

**Is a city alone enough for `user_location`?**
Yes. The object, which tailors results to where a user is, needs `"type": "approximate"` and any one of `city`, `region`, `country` or `timezone`. A fully specified version is `{"type": "approximate", "city": "San Francisco", "region": "California", "country": "US", "timezone": "America/Los_Angeles"}`.

**Where do these settings go in Managed Agents?**
Set `user_location`, and `allowed_domains` or `blocked_domains`, on the agent toolset's `web_search` entry. In the Messages API the same fields sit on the tool object, as in the code above.

**Does `max_uses` move over too?**
No. Web search in Managed Agents comes without `max_uses`, `citations` or `cache_control`.

**What does the Messages API request do if an administrator has switched web search off?**
It is refused with a 400 `invalid_request_error` stating that web search is not enabled. The failure arrives at the request level, not as an error code inside a search result.